A six-person marketing analytics team wants to try Claude for two weeks before anyone commits to a company-wide plan, and their administrator, Deon, has an afternoon to get it working. He does not want to install anything extra on their laptops.

For Claude Desktop on 3P with Amazon Bedrock, the bearer token is the simplest way to start. Deon places the token in the managed profile under `inferenceBedrockBearerToken`, and the devices need no other prerequisite. It fits a proof of concept or a single team.

The trade-offs matter if the trial grows. The token is a long-lived secret that everyone shares through the managed profile, so CloudTrail has no per-user identity for the requests. It is not recommended for a broad rollout.